The function that assembles requests for a data-pipeline debugging agent only ever appends messages, yet conversations on Claude Fable 5.2 return 400 shortly after a user connects a new plugin. The connection grows the tool list, and preserved thinking counts that as an edit: every `thinking` block's `signature` records the `system` prompt, the `tools` and the messages before it.

The developer therefore audits every path that touches those three parts between two requests of one conversation, beyond the request builder:

- compaction or truncation
- reminder or context injection
- media handling
- persistence and resume, meaning anything that re-reads a stored conversation and re-renders it
- process restarts and deploys
- plugin or MCP connections
- sub-agent transcripts
- model switching

The API's own threshold compaction and context editing never count as edits, because the check compares the conversation as it was sent.